**Q: I run a tiny startup myself. How do Juno's two founders get so much built?**

The founders of Juno, an AI health assistant for chronic illness, lean on two Anthropic products, Claude Code and Claude Cowork. "Being a team of two, you have to be extremely efficient," said CEO Marshall Gould. According to Anthropic's case study on Juno, Cowork can take a task like building a pitch deck most of the way to done on its own. For heavier work, the team kicks off large batches of agents, sometimes around 100 at once, which work a complex build in parallel.